**Decision guide: which Abency tools match the task?**

Abency is a Claude marketplace plugin that connects Claude to a marketing agency. The questions below lead from a kind of agency work to the Abency tools associated with it.

*Is the task about publishing on social media?* Abency lets users create and schedule posts from Claude. The supported networks are Facebook, Instagram, LinkedIn, TikTok and YouTube. The relevant tools include `create_post`, `get_post_status` and `delete_post`.

*Does it involve Canva?* Two Canva tools appear in Abency's tool list: `canva_list_designs` and `canva_export_design`.

*Is it about paid advertising?* Google Ads and Meta Ads can both be analyzed from Claude through Abency. Seven listed tool names begin with `ads_`: `ads_overview`, `ads_campaigns`, `ads_ad_groups`, `ads_ads`, `ads_search_terms`, `ads_timeseries` and `ads_compare`.

*Is it about choosing or studying keywords?* Keyword research and SEO tracking (SEO stands for search engine optimization) are part of what the plugin offers. Its keyword tools include `keywords_for_site`, `keywords_difficulty`, `keywords_generate_clusters` and `keywords_analyze_competitor`.

*Does it fall outside those groups?* The tool list also contains `get_brand`, `get_connections`, `get_work_order` and `hours_summary`.

A request that spans several kinds of work touches several groups. A user who wants to research keywords for a brand and then schedule a LinkedIn post, for example, is drawing on both the keyword research capability and the social publishing capability of the same plugin.